The party role that `/matter-intake` records does more than label a matter. In the litigation-legal plugin of Anthropic's claude-for-legal repository, that role drives the downstream skills. For a plaintiff-posture matter, risk triage is routed to case value and contingency economics. For a defense-posture matter, risk triage is routed instead to exposure, reserves and insurance tender.